**A conversation about handing a custom Claude skill to two teammates**

Marco, whose company is on a Claude Team plan, had written a skill to teach Claude his proposal-writing workflow, and he asked Lena how to get it into the app. She told him to package the skill folder as a ZIP file, open "Plugins" in the sidebar or claude.ai/plugins, click "Add," and pick "Upload plugin." It would then appear under Your plugins. If his sidebar still said Customize, the route was Customize > Skills, "+", "+ Create skill," then "Upload a skill."

"Will everyone see it?" Marco asked. Lena said colleagues wouldn't until he shared it, though admins could see its name and sharing status. On an Enterprise plan, she added, the organization could also download the files using an Enterprise Admin API key.

He wanted only two teammates to have it. That called for sharing, Lena explained, which works in chat and Cowork and leaves the creator in control. Publishing was the route for the entire organization, and it would hand the skill over. To share, he should open the three-dot menu (...) next to the skill, select "Share," enter names or emails, and click "Share." Sharing with an existing group needs an Enterprise plan and the Share with groups toggle.

His teammates would find the skill in their lists with Marco named as owner, grayed out until they enabled it; arriving already turned on happens only on Enterprise plans.

Marco worried about unwanted edits. Shared skills are view-only, Lena answered: recipients use them but can't alter them, and they receive his latest version at their next use. He could remove access at any time, and anyone leaving the organization loses it automatically.